Manual credential setup for the MCP tunnel Helm chart, the "Without programmatic access" path on Claude Platform (research preview), always begins with a tunnel created in the Claude Console. You need that tunnel's token and its domain. The operator then does four things: gets the tunnel token from the Console, generates a certificate authority (CA) and a server certificate, registers the CA in the Console, and supplies the credentials to the Kubernetes cluster as Secrets. This path uses `openssl`, version 1.1.1 or later.